# Design note: handling key material for an Agent Proxy pod

**Scope.** This note covers Claude Code's self-hosted Agent Proxy on Kubernetes. The proxy holds the Anthropic tokens of self-hosted runners and their sessions in memory, and its pod reads the proxy's key and TLS files from mounted Secrets.

**Where the key may be entered.** Issuing the key for a pod follows the same steps as the VM setup. From there, the only place to type or paste it is the operator's own terminal, at a prompt that reads input without echo.

**Two ways of writing a Secret that are ruled out.** The restriction applies to the Agent Proxy key and to every other private key:

| Method | Where the value ends up |
| --- | --- |
| `kubectl apply` | Copied into an annotation, by default |
| `--from-literal` | On the command line |

**Replacing a file.** A replacement goes into a new Secret. That Secret must contain the new file and also every other file that the pod reads from the old one. Once it exists, point the pod at it and wait for the rollout. The old Secret is deleted last, on two conditions: the `API:` line in the output of the proxy's `doctor` check passes, and a session works through the proxy.

**When the change doesn't come up.** A rollout that keeps waiting, or a pod in `CrashLoopBackOff`, calls for reading that pod's log, which gives the reason. A refused key is one such reason. Since the conditions for deletion haven't been met at that point, the old Secret remains.